No monitoring server exists yet for a flashcard generator that a student is writing on a laptop. She would still like to see, right in the terminal, a record of each Claude API request that her Python script makes.

OpenTelemetry's console exporter covers this case with the Anthropic Python SDK. Three lines create a tracer provider (the object that produces spans, the records of individual operations), attach a processor that hands each span to `ConsoleSpanExporter`, and register the provider. Each SDK span then prints to the console.

```python
from opentelemetry import trace
from opentelemetry.sdk.trace import TracerProvider
from opentelemetry.sdk.trace.export import ConsoleSpanExporter, SimpleSpanProcessor

provider = TracerProvider()
provider.add_span_processor(SimpleSpanProcessor(ConsoleSpanExporter()))
trace.set_tracer_provider(provider)
```

The imports span three modules: `trace` is in `opentelemetry`, `TracerProvider` is in `opentelemetry.sdk.trace`, and both `ConsoleSpanExporter` and `SimpleSpanProcessor` are in `opentelemetry.sdk.trace.export`. She places the block above her first `client.messages.create(...)`, since it must run before the first call to trace.